Enterprise Frontier Safeguards (EFS), the Claude Platform feature for bringing one's own storage and doing one's own review, doesn't cover Claude Managed Agents session data. Anthropic stores the data of each Claude Managed Agents session, and that stored data includes the session's prompts and responses. This holds even in a workspace that uses EFS.